# One set of strings: the state behind a Managed Agents workflow client

In Claude Managed Agents (beta; the SDK adds the `managed-agents-2026-04-01` header itself on `client.beta.sessions.*` calls), an agent with dynamic workflows can start a *workflow run* to handle work with many pieces, such as hundreds of documents. A client that follows those runs needs to remember very little: the IDs of runs that have begun and have not finished.

The opening event, `workflow_run.created`, and the closing event, `workflow_run.status_ended`, both carry `workflow_run_id`, which makes pairing them simple. The set is declared empty, as `open_runs: set[str] = set()` in Python or `new Set<string>()` in TypeScript. Inside the Python loop over the session's events, these branches maintain and consult it:

```python
match event.type:
    case "workflow_run.created":
        open_runs.add(event.workflow_run_id)
    case "workflow_run.status_ended":
        open_runs.discard(event.workflow_run_id)
        print(f"Run {event.workflow_run_id} ended: {event.result.type}")
    case "session.status_idle":
        if not open_runs and event.stop_reason.type == "end_turn":
            break
```

Removal happens in a single place. A `workflow_run.error` event does not mean that a run has ended, so no branch discards an ID on it. The run stays in the set until its `workflow_run.status_ended` arrives, and `event.result.type` on that event says how it ended.

An empty set is necessary for completion but not sufficient. The `workflow_run.status_ended` branch drops the ID, prints the result type and goes back to reading, because the agent then takes a turn on the run's ending notice and may start another run during it. The work counts as done only when one `session.status_idle` event satisfies both halves of the test: no run open, and a stop reason of `"end_turn"`. TypeScript states the same test as `if (openRuns.size === 0 && event.stop_reason.type === "end_turn") break loop;`. Apart from that idle, only termination of the session stops the reading.